**Naming the agent version when a Ruby session starts**

Claude Managed Agents agents are versioned, and an update that changes an agent creates a new version. A Ruby developer who wants the session request to state a version along with the ID writes the reference as a hash containing `type: "agent"`, `id` and `version`. When the ID is all that needs to be given, `agent: agent.id` is accepted as well. Either value goes in the `agent:` parameter of `client.beta.sessions.create`.

```ruby
session = client.beta.sessions.create(
  agent: {type: "agent", id: agent.id, version: agent.version},
  environment_id: environment.id,
  title: "Quickstart session"
)
```